**Using any git host from a self-hosted runner**

To work with a git host of your choice from a Claude Code self-hosted environment (public beta, Team and Enterprise plans), give the runner its own credentials for that host. Git on a runner set up this way functions against any host, including GitHub Enterprise Server. Because the runner already authenticates by itself, there is no need to have Anthropic serve git for its sessions, so you can leave off the feature that does that, the Anthropic git proxy, also known as Anthropic-managed git.